**Claude Code's notification event**

The notification event is the signal Claude Code fires when Claude finishes a task or pauses for a permission prompt while you appear to be away from the terminal. Your apparent absence is part of the condition, alongside the finished task or the pending prompt. Once the event is surfaced as a terminal bell or a desktop notification, you can start a long task in the Claude Code CLI, switch to other work, and be alerted when Claude is done or waiting for permission.